**Now and then my CI job creates an agent that's missing the fields my generator produced. No error shows up. The step is `./gen.sh | ant beta:agents create --name ...`. Any ideas?**

The pipe is the likely cause. When a piped document arrives too late, the `ant` CLI can send the request without it, and it gives no warning. For a request body that another command produces, write the output to a file first and then redirect that file to stdin:

```bash
./gen.sh > body.json
ant beta:agents create --name "CI Agent" --model '{id: claude-opus-5-6}' < body.json
```

The example uses agents, which are in beta, but the advice holds for any `ant` command that reads a JSON or YAML body from stdin. To check what was sent, add `--debug`, which prints the HTTP request and response to stderr.